The Competency Question Bank is the third part of the interview guide recommended by the job-post-builder skill in Anthropic's small-business plugin. For each competency it contains 4–6 behavioral questions, the kind that begin "Tell me about a time you...", and 2–3 follow-up probes for going deeper. Every competency starts with its name as a heading, followed by a line labeled "What we're evaluating" that describes in one sentence what good looks like.